# Choosing a client credentials provider in the MCP SDKs

When a CI/CD pipeline, daemon or background service calls a Model Context Protocol (MCP) server with no end user involved, it can use the OAuth Client Credentials extension. If a human user should explicitly authorize access, the standard MCP authorization flow is the right choice instead.

Both official SDKs, TypeScript and Python, support client credentials out of the box, and both obtain and refresh tokens automatically. The remaining decision is which provider class to create, and it follows from the language and the credential format.

| Credential format | TypeScript | Python |
|---|---|---|
| Client secret | `ClientCredentialsProvider` | `ClientCredentialsOAuthProvider` |
| JWT private key | `PrivateKeyJwtProvider` | `PrivateKeyJWTOAuthProvider` |

**Choose the JWT private key when possible.** JWT assertions are the recommended format, because they are short-lived and the signing key is not transmitted. A TypeScript service creates the provider like this:

```typescript
import { PrivateKeyJwtProvider } from "@modelcontextprotocol/client";

const provider = new PrivateKeyJwtProvider({
  clientId: "my-service",
  privateKey: process.env.CLIENT_PRIVATE_KEY_PEM,
  algorithm: "RS256",
  expectedIssuer: "https://auth.example.com",
});
```

**Choose the client secret for simpler deployments.** A secret is long-lived, so it belongs in a secrets manager, needs regular rotation, and should be scoped to the minimum permissions required. A Python service creates the provider like this, where `InMemoryTokenStorage` stands for a token storage class that the service defines itself and `"s3cr3t"` is a placeholder:

```python
from mcp.client.auth.extensions.client_credentials import (
    ClientCredentialsOAuthProvider,
)

provider = ClientCredentialsOAuthProvider(
    server_url="https://mcp.example.com/mcp",
    storage=InMemoryTokenStorage(),
    client_id="my-service",
    client_secret="s3cr3t",
    scope="read write",
    issuer="https://auth.example.com",
)
```

Spelling differs between the languages: TypeScript writes `Jwt`, while Python writes `JWT` and puts `OAuth` before `Provider`.